**What has to be filled in?**

A university research computing technician, Tomás, is writing his first Terraform block to give an automated account a place in a lab's Anthropic workspace. He wants to know the minimum he must supply.

In the public beta Anthropic Terraform provider, the `anthropic_workspace_service_account` resource requires three arguments, all of type String. They answer who, where and as what:

- `service_account_id` is the tagged ID of the service account to add.
- `workspace_id` is the ID of the workspace.
- `workspace_role` is the role to assign to the service account in that workspace.

```terraform
resource "anthropic_workspace_service_account" "example_workspace_service_account" {
  workspace_id       = anthropic_workspace.example_workspace.id
  service_account_id = "svac_01SDCCSbTxrXDpWc1phhtcfK"
  workspace_role     = "workspace_admin"
}
```

None of the three is optional, so Tomás has to state the role explicitly alongside the two IDs. The resource's remaining attributes, `created_by_actor_id`, `id` and `implicit`, are read-only, and he does not set them.